To have its AI security server allow or refuse an upload before storage, a Claude Enterprise organization turns on **Check files**. A refused upload is then never stored. The Inference hooks event behind this is `file`, and it fires only for files that a file check covers; these checks are in beta and reach only some claude.ai uploads. The server sees metadata and sensitivity labels in the file frame it receives, and it gets the entire file only after an Owner enables **Send file content**.